**Code review: cataloging Claude rate limit groups**

A teammate submitted this Python script, which uses the Rate Limits API (Claude Admin API) to build a catalog for comparing several organizations:

```python
client = anthropic.Anthropic()

catalog = {}
for entry in client.organization.rate_limits.list():
    catalog[entry.group.display_name] = ", ".join(entry.models)
```

**What is right.** The loop needs no pagination logic, since iterating the Python `list()` result pulls in more pages when required.

**Comment 1: the key.** Each entry describes a rate limit group, and its `group` object always has two fields: `type`, one of the `group_type` values, and `id`, an opaque identifier beginning with `rlg_`. The `display_name` field exists on `model_group` entries alone. It is Anthropic's current label, for example `Claude Sonnet 4.x`, intended for display and subject to change. Key on the group's `id`, which is permanent and matches in all organizations and on all workspace overrides. Don't substitute the entry's top-level `id`, because each organization gets a different one. The `models` list is no better as a key, as it changes whenever Anthropic reassigns a model to another group.

**Comment 2: the null.** `entry.models` can be null, so test it before joining.

**Revised version:**

```python
client = anthropic.Anthropic()

catalog = {}
for entry in client.organization.rate_limits.list():
    catalog[entry.group.id] = {
        "type": entry.group.type,
        "models": entry.models or [],
        "limits": {limit.type: limit.value for limit in entry.limits},
    }
```

**Optional.** If the catalog should hold one kind of group only, the `group_type` query parameter narrows the list to a single group type. Besides model groups, where several model versions share limits, the list has groups for the Message Batches API and the web search tool.